Walking through `tool_use` content blocks, executing every tool, and returning `tool_result` messages is work that a hand-written Messages API loop does for all of its tool calls. After a migration, that work shrinks to the custom tools you declare, signaled by `agent.custom_tool_use` events. The built-in tools execute without client code, inside the session sandbox of Claude Managed Agents, which is in beta.